**Q: `Ctrl+[` isn't dropping me into NORMAL mode in Claude Code's vim mode. Is only `Esc` supported?**

Both keys are supported. In Claude Code's vim editor mode, which you enable through `/config` → Editor mode, either `Esc` or `Ctrl+[` switches to NORMAL mode. They work from INSERT mode and from VISUAL mode.

The likely cause of your trouble is a version requirement. In terminals that use the Kitty keyboard protocol, `Ctrl+[` needs Claude Code v2.1.242 or later. If your terminal uses that protocol and your Claude Code version is older, update it, or press `Esc` in the meantime, since the version condition applies only to `Ctrl+[`.